**`workspace:developer` for a cURL session request**

`workspace:developer` is a Workload Identity Federation scope, and it is the default one. Workload Identity Federation lets a workload exchange its identity token for a Claude API access token. When the token is meant for a cURL request that creates a Claude Managed Agents (beta) session with file references in `metadata`, federation is set up with this scope. The request can read the token from `ANTHROPIC_AUTH_TOKEN`, which should be set only in the shell running cURL, because it takes precedence over federation settings.